**Q: So I brought my projects over from claude.ai, and I can see there's a folder on each one, but when I ask Claude about it in Chat it can't see anything inside. Did the import break?**

Nothing broke. When a claude.ai import into Claude Desktop on third-party (3P), the mode that uses your organization's own inference provider, brings over a project, it puts a folder on that project. In Chat, Claude can't read that folder until you add it to the project again yourself. Do this once for each imported project: open the project's page, click **Add** next to **Folder**, select the project's folder, and start a new conversation in the project. Importing the project a second time does not make the folder readable.